**Init message says `pending` for my MCP server. How do I find out whether it wants credentials?**

*I log the server list at startup in the Claude Agent SDK and expected it to flag auth problems right there.*

The system init message can't always tell you. Its `mcp_servers` array may still show `pending` for a server that needs authorization at the moment the message is emitted. To confirm whether the server needs credentials, poll the status: call `mcpServerStatus()` in the TypeScript SDK or `get_mcp_status()` in the Python SDK.

If the server issued an authorization challenge and Claude Code had no token to send, the SDK reports it as `needs-auth` (no usable sign-in was found) or `failed` (Claude Code couldn't read its credential store, identified by an `error` starting with `Couldn't read the stored credentials` or `A request to MCP server`).